**Q: Can I show my own camera with the same Canvas API I'd use for other participants in the Zoom Video SDK for Windows?**

You can. The Canvas API, in which the SDK renders video straight into a window handle you supply, is one of two options the Zoom plugin's `video-sdk/windows` skill gives for self video. Fetch the session with `sdk->getSessionInfo()`, get your own user object with `session->getMyself()`, take its canvas with `myself->GetVideoCanvas()`, and subscribe your window to it:

```cpp
IZoomVideoSDKSession* session = sdk->getSessionInfo();
IZoomVideoSDKUser* myself = session->getMyself();
IZoomVideoSDKCanvas* canvas = myself->GetVideoCanvas();
canvas->subscribeWithView(selfVideoHwnd, aspect, resolution);
```

Here `selfVideoHwnd` is the window for your own picture, and `aspect` and `resolution` are values such as `ZoomVideoSDKVideoAspect_PanAndScan` and `ZoomVideoSDKResolution_Auto`. The other option is a preview through the video helper.